Last week the team behind a wedding-catering quote agent changed three things at once to make its Claude API calls faster: they switched models, shortened the prompt and lowered `max_tokens`, the hard limit on response length. Replies arrive sooner, but some quotes read worse, and nobody can say which change caused it.

A more careful method appears in the Claude Cookbook notebook "latency optimization on the Claude API" (https://platform.claude.com/cookbook/latency-optimization-latency-optimization). Working on a sample agent with a latency eval, it applies one latency reduction technique at a time and checks that output quality stays above a threshold. Following that approach, the team would revert to the original setup, make a single change, measure the response time, and confirm quality still clears their bar before adding the next one. The `max_tokens` change deserves suspicion: when a response reaches that limit, the API cuts it off, perhaps mid-sentence or mid-word.